**Q: I've set up several Claude plugins, and I noticed that the Fysigo one lists something called fysigo-mcp. What is it for, and when is it meant to be used?**

The fysigo-mcp component of the Fysigo plugin is for running a Fysigo coaching practice through the Fysigo MCP server, and it is marked "18+ only." Its description in the Claude marketplace gives two conditions for using it. The Fysigo tools have to be connected, and a coach or member has to make a relevant request, such as asking to build, change, assign, review or log a training program.

The description names both coaches and members as people whose requests apply. The plugin lists fysigo-mcp separately from the Fysigo connector, which connects to app.fysigo.com.